**`create_calendar_event` as a `@beta_tool`: required and optional inputs**

`create_calendar_event`, an example tool for the Anthropic Python SDK's beta tool runner, has three required inputs: `title`, `start` and `end`, all strings. Its two optional inputs, `attendees` and `recurrence`, default to `None`. Details beyond the type hints appear in the docstring's `Args:` entries.

```python
@beta_tool
def create_calendar_event(
    title: str,
    start: str,
    end: str,
    attendees: list[str] | None = None,
    recurrence: dict | None = None,
) -> str:
    """Create a calendar event with attendees and optional recurrence.

    Args:
        title: Event title.
        start: Start time in ISO 8601 format.
        end: End time in ISO 8601 format.
        attendees: Email addresses to invite.
        recurrence: Dict with 'frequency' (daily, weekly, monthly) and 'count'.
    """
```